**Q: My Standards Track MCP SEP is entirely about how clients display things. Nothing changes on the wire. Do I still need a conformance scenario?**

No. Under SEP-2484, the Model Context Protocol proposal created 2026-03-27, a SEP is exempt and needs no conformance scenario at all when every one of its normative requirements is not protocol-observable, meaning it governs client rendering, implementation internals or similar. "MUST be rendered in a monospace font" is a requirement of that kind. The exemption is not the same as a framework gap, where the behavior is observable but the conformance framework can't express it yet; only the not-observable category makes a SEP exempt. Before marking the SEP `Final`, your sponsor confirms that the exemption is documented in the SEP.